Kwame, a systems administrator at an architecture firm, has exactly one Artifact to remove and no wish to write a program for it. He has a terminal open, the Artifact's ID, and his compliance API key.

A single curl command against the Claude Compliance API's Delete Code Artifact endpoint does the job. He sets `ARTIFACT_ID` to the tagged ID (something like `cart_abc123`) and `ANTHROPIC_COMPLIANCE_API_KEY` to his key, then runs:

```bash
curl https://api.anthropic.com/v1/compliance/apps/code/artifacts/$ARTIFACT_ID \
    -X DELETE \
    -H 'anthropic-version: 2026-10-21' \
    -H "Authorization: Bearer $ANTHROPIC_COMPLIANCE_API_KEY"
```

The key travels as a Bearer token in the `Authorization` header, and `-X DELETE` sets the method. Kwame should print the variable and check the ID first: the command permanently deletes the Code Artifact with all its versions and cannot be undone. After a 200, content removal completes asynchronously.